**Q: A Claude Code plugin has its own `plugin.json`, and my marketplace entry declares components too. With `strict` left at its default, does everything just get merged?**

Not everything. With `strict` unset or `true`, Claude Code loads the manifest (`plugin.json`) and appends the entry's `commands`, `agents`, `skills`, `outputStyles`, and `themes` to it.

Hooks are handled per event. The entry's matchers for an event replace the manifest's matchers for that same event, while events declared only in the manifest keep theirs. Suppose both the manifest and the entry define `PostToolUse`: the entry's `PostToolUse` matchers are used and the manifest's are replaced. Any other event that only the manifest defines is left as it is.